A cap of 256 tokens on generated output is spelled differently in the two text interfaces of the `anthropic` Python SDK. Text Completions, which 1.x removes, took the cap as `max_tokens_to_sample=`. A request ported to Messages can keep any `stop_sequences=` argument exactly as it was, but the cap goes to `client.messages.create()` as `max_tokens=`:

```python
message = client.messages.create(
    model="claude-opus-5-6",
    max_tokens=256,
    messages=[{"role": "user", "content": "Why is the sky blue?"}],
)
```